An engineering manager, Ilse, is drafting ground rules for how her team should check the Claude Code shortcuts they write, from the first draft until after release.

The testing guide in the plugin-dev plugin's command-development skill (anthropics/claude-plugins-official) lists seven best practices for testing Claude Code slash commands:

1. Test early and often, validating during development.
2. Automate validation, using scripts for repeatable checks.
3. Test edge cases, not just the happy path.
4. Get feedback by having others test before wide release.
5. Document tests, keeping the scenarios for regression testing.
6. Monitor in production, watching for issues after release.
7. Iterate, improving the command based on real usage data.

The list spans the period Ilse cares about, from development to real use. For the automation item, the same guide supplies scripts such as `validate-command.sh` and `validate-frontmatter.sh`. Its stated rationale is that systematic testing catches issues early and builds confidence in command reliability.